`meetingService->Get[Feature]Controller()` is the getter form used in step 1 of the Zoom Windows Meeting SDK's 3-step feature pattern, as described in the architecture guide of the Zoom plugin in Anthropic's knowledge-work-plugins repository. Here `meetingService` is an `IMeetingService` pointer, and the call returns the controller, the object whose methods operate one feature. The guide shows it for audio, chat and video:

```cpp
IMeetingAudioController* audioCtrl = meetingService->GetMeetingAudioController();
IMeetingChatController* chatCtrl = meetingService->GetMeetingChatController();
IMeetingVideoController* videoCtrl = meetingService->GetMeetingVideoController();
```